A landscape architect has spent an afternoon in a chat with Claude working on planting schedules and site notes. Now the client wants copies, and she would rather not download everything, open another website and upload it all again.

The WeTransfer plugin, listed in the Claude marketplace, covers this step. It sends files from a chat via WeTransfer, and it offers two ways to deliver them. She can get a shareable link and pass it to the client herself, or she can have the files emailed to recipients. Both routes run through her own WeTransfer account, which she connects to the plugin. The marketplace listing sums it up this way: "Send files from your chat via WeTransfer — get a shareable link or email them to recipients, using your own WeTransfer account."